Before a week of leave, Nadia, a vice president of customer support, realized her deputy would start Monday without the background she normally has. Her managers and her executive assistant also write briefings in different formats, which makes them slow to compare.

Nadia has already customized the /start skill from the Productivity plugin in Claude Cowork, the skill that walks next week's calendar and writes a brief per meeting. Her version carries her skip list of meetings, her prep tiers and her agenda format. She shares that customized /start with her teammates. Her direct reports and her executive assistant then produce briefings in the same shape, and the deputy covering for her walks into Monday with the same context Nadia would have had.